`google_cloud` and `google-cloud` are two spellings of the option that adds Claude Models on Google Cloud (Anthropic managed) to the main `anthropic` package. The underscore form is the Python extra:

```bash
pip install -U "anthropic[google_cloud]"
```
```python
from anthropic import AnthropicGoogleCloud

client = AnthropicGoogleCloud()
```

The hyphen form is the Rust feature:

```bash
cargo add anthropic --features google-cloud
```
```rust
let client = anthropic::platforms::google_cloud::Client::from_env()?;
```

Both clients are in beta. In Rust, the module path `google_cloud` uses an underscore even though the feature name has a hyphen.